A developer who wants Claude to see how long a task has been running must choose where to put that reading in a Claude API request. Editing the `system` field with an updated time is the wrong choice and should never be done. The reading belongs in a freshly appended message that follows the most recent user message. On models that accept one, that appended message is a mid-conversation system message, meaning a system message placed within the conversation itself.